A two-person studio wants to prototype an agent that cleans up game localization files over several hours. One founder saw the word "beta", assumed there was a waitlist, and began sketching a hand-written agent loop to fill the gap until approval arrived.

No such wait exists. Claude Managed Agents, the pre-built harness for long-running and asynchronous agent work, is in beta, yet developers can use it without applying to join. This holds for cloud sandboxes, which Anthropic manages, and for self-hosted sandboxes on the studio's own infrastructure. The studio needs credentials for the Claude API or a cloud platform that offers Managed Agents, a beta header on each request, and an organization without HIPAA readiness enabled. MCP tunnels and dreaming are different: they are in a more limited research preview that requires an access request.